**`database/migrations` in the email-agent demo**

The `database/migrations` directory belongs to the email-agent demo in the anthropics/claude-agent-sdk-demos repository. It holds SQL migration files, which are scripts that evolve the schema of the demo's email database. One such file is `add-imap-uid.sql`, dated 2025-10-28, which added an `imap_uid` column to the `emails` table. Each file in the directory is SQL that gets applied to the database with the SQLite CLI, with Bun, or from TypeScript.